**Question:** Our code comments link to three different documentation hosts: docs.anthropic.com, docs.claude.com and platform.claude.com/docs. Which came first, and which is newest?

**Answer:** You listed them in chronological order, because Anthropic's developer documentation moved twice during 2025. The first move came on September 16, 2025, when Anthropic Docs at docs.anthropic.com became Claude Docs at docs.claude.com as part of unifying the developer offerings under the Claude brand. The second came on November 19, 2025, when a new documentation platform opened at platform.claude.com/docs. That launch placed the documentation side by side with the Claude Console for a unified developer experience, and docs.claude.com was set to redirect to the new location. Of your three hosts, platform.claude.com/docs is the most recent.